Building an agent in a breakout of the Agent SDK workshop (`anthropics/agent-sdk-workshop`, written in Python) is a matter of choosing ready-made parts. The tools already exist in `_shared/tool_library.py`, and the sub-agents already exist in `_shared/subagent_library.py`. A participant opens the breakout's `config.py` and names the wanted parts in two lists. Groups of tools go in `TOOL_CATEGORIES`, and sub-agents go in `SUBAGENTS`.

```python
TOOL_CATEGORIES = ["ops"]
SUBAGENTS = ["procedure_runner"]
```